**What loads at registration and what loads at invocation**

Some of an agent file's trigger text enters context as soon as the agent is registered, and some appears only once the agent is actually invoked. Anthropic's plugin-dev plugin explains this split in the triggering guide of its agent-development skill. The text that loads on registration, which the harness reads to make its dispatch decision, is the `description:` field of the YAML frontmatter. The text that waits for invocation, a bulleted set of worked scenarios written in prose, is the body section headed "When to invoke".